Some custom tool calls in Claude Managed Agents need no approval step: your client executes the tool immediately and reports the output. It takes the tool's name and input from the event, runs its own `callTool` function, and replies with `user.custom_tool_result`, using the event's `id`.

```typescript
const text = await callTool(event.name, event.input);
await client.beta.sessions.events.send(session.id, {
  events: [{
    type: "user.custom_tool_result",
    custom_tool_use_id: event.id,
    content: [{ type: "text", text }],
  }],
});
```

This TypeScript path, built on a beta SDK method, applies when the `agent.custom_tool_use` event has `evaluated_permission: "allow"`.